The `page` parameter on Admin API group and custom-role lists for Claude Enterprise takes an opaque cursor. Its value is the `next_page` field of the previous response, passed along unchanged. Requests continue this way until `next_page` is `null`. These lists do not use the ID-based pagination of member and invite lists.